Claude usage bundles do not replace a plan's included usage. The usage that comes with a Pro, Max, Ultra, or Team plan works the same as before a bundle was bought. Bundle credits, which are usage credits pre-purchased at a discount, only apply after you have exceeded your plan's limits and are using usage credits.